The Google Drive listing in the Claude marketplace, which links a user's Drive to Claude, names four tasks for which the connection is useful. They are finding project notes, extracting data from spreadsheets, preparing meeting materials, and organizing files scattered across the user's Drive. The four tasks are the listing's own examples of where the connection helps.